`aws bedrock put-trusted-access-program-project-enrollment` enrolls an Amazon Bedrock project in Enterprise Frontier Safeguards (EFS), the Anthropic feature that keeps retained prompts and responses in storage the customer controls. A platform that serves Claude to its own end customers runs this AWS CLI command on each end customer's project. The program identifier is `anthropic-efs`, and `--opt-in enabled` is the value that turns EFS on.

```bash
aws bedrock put-trusted-access-program-project-enrollment \
  --program-identifier anthropic-efs \
  --project-identifier "$PROJECT_ID" \
  --opt-in enabled \
  --region us-east-1
```